**I'm new to this and writing a parser for the external keys list. What does the response body look like at the top level, and how do I know when I've got everything?**

The Claude API's beta List External Keys endpoint, `GET /v1/organizations/external_keys`, returns two top-level fields. The first, `data`, is an array of `BetaExternalKey` objects, which are the external key configs on the current page. The second, `next_page`, is either a string or null.

A string in `next_page` is an opaque cursor for the following page, and you pass it back as `?page=` to fetch that page. A null means that no more results exist, so that is your signal that the list is complete. Type the field as nullable in your parser, and end your loop on the null value.